The Python method `slack_channels.list` of the Claude Tag API (beta, Claude Enterprise organizations only) takes Slack's own workspace ID in `slack_workspace_id`. Its result can be used directly in a `for` loop, which requests additional pages whenever they are needed. Each channel has an `id` issued by the API and Slack's own ID under `slack.channel_id`.

```python
client = anthropic.Anthropic()

channels = client.beta.organization.claude_tag.slack_channels.list(
    slack_workspace_id="T01ABCD2EFG"
)

# Automatically fetches more pages as needed.
for channel in channels:
    print(f"{channel.id}: {channel.slack.channel_id}")
```